# Worked example: an organization review with the Anthropic TypeScript SDK

An administrator wants to look over activity, user-level usage and cost, spend limits and RBAC (role-based access control) groups, then delete one limit and one group that are no longer wanted. Every method involved is in beta, under `client.beta.organization`. In the code, `client` is an SDK client instance and `params` stands for each call's parameter object.

```ts
const org = client.beta.organization;

const summaries = await org.analytics.summaries.list({ ...params });
const activity = await org.analytics.users.list({ ...params });
const userUsage = await org.analytics.userUsageReport.list({ ...params });
const userCost = await org.analytics.userCostReport.list({ ...params });

const limits = await org.spendLimits.list({ ...params });
const limit = await org.spendLimits.retrieve(spendLimitID);
await org.spendLimits.delete(spendLimitID);

const groups = await org.rbacGroups.list({ ...params });
const group = await org.rbacGroups.retrieve(rbacGroupID);
await org.rbacGroups.delete(rbacGroupID);
```

**Analytics.** The first four calls are GET requests under `/v1/organizations/analytics/`, ending in `summaries`, `users`, `user_usage_report` and `user_cost_report`. In that order they return `BetaAnalyticsSingleDayActivitySummariesPageCursor`, `BetaAnalyticsUserActivitiesPageCursor`, `BetaAnalyticsUsageUsersItemsReportPageCursor` and `BetaAnalyticsCostUsersItemsReportPageCursor`.

**Spend limits.** `limits` is a `BetaSpendLimitsPageCursor` from GET `/v1/organizations/spend_limits`. `limit` is a `BetaSpendLimit` from GET `/v1/organizations/spend_limits/{spend_limit_id}`. Sending DELETE to that same ID path produces a `SpendLimitDeleteResponse`.

**RBAC groups.** `groups` is a `BetaRBACGroupsPageCursor` from GET `/v1/organizations/rbac_groups`, and `group` is a `BetaRBACGroup` from GET `/v1/organizations/rbac_groups/{rbac_group_id}`. The DELETE on the ID path returns `BetaDeletedRBACGroup`. To change the group instead, the administrator would call `update(rbacGroupID, { ...params })`, a POST to the ID path. A new group comes from `create({ ...params })`, a POST to `/v1/organizations/rbac_groups`. Both return `BetaRBACGroup`.